**Q: I kicked off a Cowork task on my desktop where Claude is browsing a bunch of sites, and now I have to leave my desk for the afternoon. Am I stuck waiting until I'm back to change what it's doing?**

No. A Claude Cowork session started on desktop can be steered from web or mobile, as long as the Claude Desktop app stays open on your computer. The app matters because Claude driving a browser depends on it, even for sessions that run in the cloud. Leave it open, then open the same session at claude.ai or in Claude for iOS or Android and redirect the work there.

Web and mobile access covers Pro, Max, Ultra and Team plans (beta on Team), plus Enterprise plans when an owner enables it.